**Troubleshooting: web access in Claude Managed Agents does not match expectations**

These entries concern `web_search` (searches the web, used to find pages) and `web_fetch` (retrieves content from a URL), two tools in the prebuilt `agent_toolset_20260401`.

**Symptom: the agent can reach the web, though nobody enabled web tools.**
Check whether the toolset was declared like this:

```json
{ "type": "agent_toolset_20260401" }
```

With no overrides, all eight built-in tools are enabled. Fix it by listing both web tools in the per-tool `configs`:

```json
{
  "type": "agent_toolset_20260401",
  "configs": [
    { "name": "web_fetch", "enabled": false },
    { "name": "web_search", "enabled": false }
  ]
}
```

**Symptom: the environment's network setting has no effect on the web tools.**
Look at which `networking` choice the environment uses. Only `limited` restricts `web_search` and `web_fetch`; the other choices leave them unrestricted.

**Symptom: web calls do not run on the worker in a `self_hosted` environment.**
This is expected. A self-hosted worker supplies and runs the file and bash tools, but both web tools run on Anthropic's servers in either environment type, `cloud` or `self_hosted`.

**Check: a web tool is enabled for known sites under `limited` networking.**
Confirm that the sites appear in two places. They belong in the web tool's `allowed_domains`, which is where known sites go whenever a web tool is turned on. Under `limited` networking they also belong in the environment's `allowed_hosts`. If only one list has them, add them to the other.